**Pyvar Derivatives: the plugin summary and the skill description compared**

The Claude marketplace listing for Pyvar Derivatives describes the plugin's coverage twice. A short summary sits under the plugin's name, and a longer description accompanies its included skill, `pyvar-derivatives`. Both give the same total of 62 functions, but each names topics that the other leaves out.

**Named in both.** Black-Scholes (shortened to BS in the summary), the Heston, SABR and Dupire models, exotic options and bonds appear in each text. The skill description is more specific about two of them: it speaks of "exotic Monte Carlo options", meaning non-standard options priced by simulation, and it pairs bonds with duration, a measure of interest-rate sensitivity.

**Named in the summary.** The summary adds LSM (commonly least-squares Monte Carlo), IRS/CDS (interest rate swaps and credit default swaps) and FX (foreign exchange).

**Named in the skill description.** Tree options, rough-vol (rough volatility) models and the yield curve show up here. The displayed description is truncated after the words "yield curve", so the visible list is partial.

**Where the functions run.** The skill description is also the text that identifies the service behind the plugin. It says that `pyvar-derivatives` runs "pyvar's 62 derivatives-pricing functions on the live pyvar.com API".

A reader checking on claude.com whether Pyvar Derivatives covers a given topic needs both texts. Someone interested in credit default swaps finds them in the plugin's summary, while someone looking for rough-vol models or yield curve functions finds them in the skill's description.